Program resources have a pair of tools available to Claude, `growsurf_create_program_resource` and `growsurf_delete_program_resource`, named for creating and deleting a resource. Account creation has `growsurf_create_account`, and there is also a tool called `growsurf_agent_program_creation_eval`. All four are on the tool list of the GrowSurf plugin, the Claude marketplace entry for GrowSurf referral and affiliate programs.